A site reliability engineer keeps all of her company's monitoring setup in code. She wants a Go program to register the place where the organization's telemetry should go, and to edit that entry when her monitoring stack changes.

The Anthropic Go SDK covers both steps with the beta resource `client.Beta.Organization.TelemetryDestinations`. `New` creates a telemetry destination with POST /v1/organizations/telemetry_destinations. `Update` changes an existing one. It takes a `destinationID` and also uses POST, on /v1/organizations/telemetry_destinations/{destination_id}. Both take a `context.Context` first and return `*anthropic.BetaTelemetryDestination`.

```go
var newParams anthropic.BetaOrganizationTelemetryDestinationNewParams
// set the new destination's fields on newParams
created, err := client.Beta.Organization.TelemetryDestinations.New(ctx, newParams)

var updateParams anthropic.BetaOrganizationTelemetryDestinationUpdateParams
// set the changes on updateParams
updated, err := client.Beta.Organization.TelemetryDestinations.Update(ctx, destinationID, updateParams)
```